**Turning a Python exception into something Claude can read**

A handler that raises should produce an error result for Claude, and it should also stop the remaining desktop actions of that turn from running. Catching the exception at each call achieves both, with a Boolean carrying the failure forward:

```python
NOT_EXECUTED = "Not executed: an earlier computer action in this turn failed."

tool_results = []
failed = False
for block in response.content:
    if block.type != "tool_use" or block.toolset_name != "computer":
        continue
    result = {
        "type": "tool_result",
        "tool_use_id": block.id,
        "toolset_name": "computer",
    }
    if failed:
        result["content"] = NOT_EXECUTED
        result["is_error"] = True
    else:
        try:
            result["content"] = handle_computer_action(block.name, block.input)  # your handler
        except Exception as err:
            result["content"] = f"Error: {err}"
            result["is_error"] = True
            failed = True
    tool_results.append(result)
```

In this processing pattern for the `computer_toolset_20260801` computer use toolset on Claude Platform, that Boolean is the `failed` flag.